# Worked example: a trusted parent folder and an untrusted subfolder

Maya accepted Claude Code's workspace trust dialog for `~/work`, which is not a git repository. Later she unpacks a colleague's project into `~/work/reports`, also outside git, and starts an interactive terminal session there with `claude`. She has trusted only the parent folder, which is one of the two typical ways a session begins before its project is trusted. The other is a `claude -p` or SDK session in an untrusted repository, or in a folder outside a repository that wasn't trusted directly. Either way, Claude Code uses just a portion of the project's configuration.

The project contains three things of interest.

1. **A server in `.mcp.json`, approved in the project's own settings.** Claude Code asks Maya before connecting it. The approval that shipped with the project carries no weight.
2. **A `headersHelper` on that server.** Claude Code doesn't run it yet and shows the trust dialog again. Until Maya accepts, the server is connected with only its static `headers`. Had she used `claude -p` or the SDK, the helper would have stayed off, with one `headersHelper not run` line per server on stderr.
3. **A project subagent with hooks in its frontmatter.** Those hooks are not used, and Claude Code offers no dialog for them. A project `@skills-dir` plugin gets the same treatment, as do `extraKnownMarketplaces` entries from the project or from an `--add-dir` directory. These items also go unused in `claude -p` and SDK sessions in a never-trusted folder.